**Worked example: a model catalog screen fed by the Claude Models API**

An internal tool needs a screen that lists Claude models by family, with a few capability columns beside each one. Three additions to `GET /v1/models` and `GET /v1/models/{model_id}` in October 2026 supplied the data.

*Step 1: the headings.* The `line` field arrived on October 1, 2026 and named the model line that a model belongs to. Claude Opus 4.5 and Claude Opus 4.6 both reported `opus`, so the screen needs no ID parsing. A model that belongs to no line has `line` set to `null`, and the code gives those models their own heading. Here `models` is a Python list of model objects already decoded from JSON:

```python
groups = {}
for model in models:
    heading = model["line"] if model["line"] is not None else "No line"
    groups.setdefault(heading, []).append(model)
```

*Step 2: the thinking column.* From October 5, 2026, `capabilities.thinking.types.disabled` reported whether a model accepts `thinking: {type: "disabled"}`, the setting that turns thinking off. Reading it answers the question before any message is sent.

*Step 3: the tool columns.* On October 6, 2026, both endpoints gained `capabilities.server_tools`, which covered acceptance of the web search tool and the code execution tool for each model.

*Step 4: choosing the right path.* The column titled "Accepts code execution tool" must read `capabilities.server_tools.code_execution`. A similarly named top-level field, `capabilities.code_execution`, reported something else: whether code can call the other tools in the request. If the screen shows that value too, it belongs in a separate column titled "Code can call other tools".